`xhigh` is the effort value that Anthropic's Python example of an orchestration mode uses on the Claude API. An orchestration mode is a session switch that makes fan-out to parallel subagents the default, and it relies on an ordinary documented effort level. Nothing hidden sits above the documented levels. The example applies effort at the top level of each request, and setting it there requires no beta header.

```python
MODEL = "claude-opus-5-6"
EFFORT = "xhigh"
```